# Design Note: An Agent Whose Reach Is Defined in Code

**Problem.** An agent made with the Claude Agent SDK is bounded by its tools. One built around web search cannot go beyond searching the internet, and one built around files is limited to its own filesystem. Our agent has to work with a Git repository's history, and it should do so through a known set of tools.

**Approach.** We connect a server that speaks the Model Context Protocol (MCP), the open-source standard for AI-tool integrations. MCP offers an easy link from an agent to outside systems, including databases, APIs, file systems and specialized services.

**Declaring the server.** In the Python SDK, a local server is described by a dictionary that maps its name to the `command` that launches it and the `args` for that command. `git_repo_root` below holds the repository's top-level path.

```python
git_mcp = {
    "git": {
        "command": "uv",
        "args": ["run", "python", "-m", "mcp_server_git", "--repository", git_repo_root],
    }
}

options = ClaudeAgentOptions(
    model="claude-opus-5-5",
    mcp_servers=git_mcp,
    allowed_tools=["mcp__git"],
    disallowed_tools=["Bash", "Agent", "WebSearch", "WebFetch"],
    permission_mode="acceptEdits",
    setting_sources=[],
)
```

**Two narrowing decisions**, both taken from the Claude Cookbook observability agent example:

- *Other tools are switched off.* Putting `Bash`, `Agent`, `WebSearch` and `WebFetch` in `disallowed_tools` ensures that the agent relies on its MCP tools. Blocking Bash matters most here, because it rules out running git commands from a shell.
- *Outside settings are not read.* An empty `setting_sources` list means no user or project settings are loaded. The set of MCP servers is then exactly what `mcp_servers` contains, which is one server named `git`.